**Claude Code features that no Owner can enable under the unified HIPAA configuration**

Some restrictions of the unified HIPAA configuration on Claude Enterprise can be lifted with a toggle, but four Claude Code features have no such switch. An Owner who enables cloud sessions won't unlock them, and a developer's request for access can't be met through organization settings. The four that remain out of reach are self-hosted environments, ultrareview, Code Review, and the `/big-bets` command.